To avoid a surcharge it assumed existed, a genealogy service chops long family archives into small pieces before sending them to Claude, then stitches the answers together by hand.

On the Claude API, long-context requests are billed at standard pricing, so a lengthy archive carries no special long-prompt rate on most models. There is one exception: on Claude Haiku 5.5, prompts over 100,000 tokens cost more. If the service runs on Claude Haiku 5.5, an archive of 150,000 tokens crosses that line, and keeping prompts at or under 100,000 tokens avoids the higher price. On other models, price alone is no reason to split. To see which side of the threshold an archive falls on, the developer can estimate the request with the token counting API before sending it.